Can an agent session run on a Mythos or Fable model? Yes, for seven specific IDs. On the Mythos side they are `claude-mythos-preview`, `claude-mythos-5`, `claude-mythos-5-1`, and `claude-mythos-5-2`. On the Fable side they are `claude-fable-5`, `claude-fable-5-1`, and `claude-fable-5-2`. All seven belong to the supported model list of Claude Managed Agents, which is a beta feature of Claude Platform.